An engineer at a meal-delivery startup has a slide ready with one number: the seconds saved on each customer-support reply from their Claude API bot. The best result combines several changes that add nothing to the bill with one that raises it, and the slide doesn't mention this.

The claude-api skill's `/claude-api latency-optimize` workflow, aimed at cutting time per completed task, reports seconds, quality and cost together. Quality comes from the project's eval, its test of whether answers held up. Where a result depends on paying more, the report shows beside it what the changes that add no cost give on their own.

The slide therefore needs two results side by side. One covers only the changes that add no cost, and the other includes the paid change. Each lists its wait in seconds, its eval outcome and its cost in dollars.